**Q: Quick sanity check: in the Zoom Video SDK, other participants and my own user are the same kind of object with the same methods, correct?**

Correct. The Zoom plugin's Windows Video SDK guide (`anthropics/knowledge-work-plugins`) shows both as `IZoomVideoSDKUser`, and remote users have the same methods as the local one. You reach them through the session object, `IZoomVideoSDKSession`, returned by `getSessionInfo()`:

```cpp
sdk->getSessionInfo()->getMyself();
session->getRemoteUsers();
```

`getMyself()` returns your local `IZoomVideoSDKUser*`, and `getRemoteUsers()` returns an `IVideoSDKVector<IZoomVideoSDKUser*>*`. The session also offers `getSessionName()`, `getSessionID()` and `getSessionHost()`. Methods shared by local and remote users include `getUserID()`, `getUserName()`, `isHost()`, `isManager()`, `getVideoStatus()`, `getAudioStatus()`, `getShareActionList()` and `getRemoteCameraControlHelper()`.